**What has to come right before a mid-conversation system message?**

*Getting a 400 from the Claude Messages API when I insert a system message after Claude's plain text reply. What's it allowed to follow?*

On models that support mid-conversation system messages, a `role: "system"` message carrying content has two valid predecessors. Content here means `text`, `tool_addition`, or `tool_removal` blocks. The message must come directly after a `user` turn, and a user turn holding `tool_result` blocks counts. Alternatively, it can come directly after an `assistant` turn that ends in a server tool result. An ordinary assistant text reply is neither, which explains your 400 error. Add the next user turn first and append the system message after it. One further limit applies after an assistant turn ending in a server tool result: `text` blocks are accepted there, but tool changes are not.